**Design note: loud and quiet changes in the `anthropic` Python SDK 1.x**

Some behaviour changes between 0.x and 1.x of the `anthropic` Python SDK announce themselves with an error, and others alter results without one. The two groups call for different kinds of attention during an upgrade.

*Loud changes.* The Amazon Bedrock clients, `AnthropicBedrock()` and `AsyncAnthropicBedrock()`, need a region. On 0.x, a client with no configured region produced a warning and ran against `us-east-1`. On 1.x the constructor raises `ValueError` when it finds no region anywhere, so the failure comes before any request is made. Header values of type `bytes` also raise on 1.x, and the repair is a call to `.decode()`:

```python
# trace_id holds bytes
extra_headers = {"X-Trace-Id": trace_id.decode()}
```

Loudest of all are static errors. With 1.x installed, nearly every call site that the upgrade overlooked is a type error, so running the project's type checker, such as `pyright` or `mypy`, is an efficient way to find them.

*Quiet changes.* Header names are now compared without regard to case. Code that wrote `X-Tag` and `x-tag` to put two lines on the wire keeps only the later entry. When both values matter, send one comma-joined value such as `"alpha,beta"` under a single name.

Bedrock streaming also changes. Event types that the SDK does not recognise are skipped, where 0.x yielded them to the caller. The one known case is the `amazon-bedrock-invocationMetrics` frame. A filter written to discard that frame has nothing left to do and can be removed. Code that read the invocation metrics stops receiving them on 1.x, and the SDK asks the people who relied on them to open an issue.